Moderators on a fan-fiction community suspended a member, and the developer tried to mirror that on the member's Claude Platform user profile by sending `enforcement_status` in an update. The API answered with a `400`.

Two separate fields are involved. `enforcement_status` and `enforcement_actions` are set by Anthropic and describe restrictions or bans that Anthropic has placed on the profile. A create or update request containing either field returns a `400`. The community's own decision about an account belongs in `external_user_details.account_status`. With the Python SDK, where `profile_id` is the member's `uprof_` ID, the corrected call is:

```python
client = anthropic.Anthropic()

profile = client.user_profiles.update(
    profile_id,
    external_user_details={"account_status": "suspended"},
)
```

Code that copies a retrieved profile into an update request needs to strip both enforcement fields first.